# Briefing: What the Claude Code Base Action Reports After a Run

**Subject.** The outputs and output visibility of `anthropics/claude-code-base-action`, the GitHub Action that runs Claude Code within GitHub Actions workflows.

**The four outputs.** The action exposes these values:

- `conclusion` reports the execution status of Claude Code, either 'success' or 'failure'.
- `execution_file` is the path to a JSON file holding the Claude Code execution log.
- `structured_output` is a JSON string with the structured output fields, produced when `--json-schema` is provided in `claude_args`.
- `session_id` identifies the Claude Code session and can be used with `--resume` to continue the same conversation.

**The link to `claude_args`.** One output depends on an input. `claude_args` carries additional arguments that go directly to the Claude CLI, and `--json-schema` must appear there for `structured_output` to contain the structured fields. Claude Code settings travel separately, through the `settings` input, which takes a JSON string or the path of a settings JSON file.

**Full output and secrets.** The `show_full_output` input displays the full JSON output. It carries a warning that it may expose secrets, and its default is `'false'`. The default does not hold in every run: when GitHub Actions debug mode is active, the action enables `show_full_output` automatically. Anyone turning on debug mode for a workflow that uses this action should expect the full JSON output, with the same risk of exposed secrets.